**Reaching one person, a group, or everyone with a Claude project**

On a Team or Enterprise plan, the creator of a classic Claude project might want a single colleague in it, a long list of people, or the whole organization. An email address covers the first case (individual sharing), and an email list covers the second (bulk sharing). The third is organization-wide sharing, which can be chosen at creation or applied later, even to a private project, unless an Owner or Primary Owner has disabled public projects, which blocks it at both points.